**My app lets users fix typos in messages they already sent to Claude. That's harmless for prompt caching, right? The conversation is basically unchanged.**

It isn't harmless. Prompt caching on the Claude API lowers latency and cost only when the beginning of the prompt is byte-for-byte identical to a recent request, and editing an earlier message alters those bytes. Two other common culprits work the same way: putting tools in a different order, and interpolating a timestamp into the system prompt. All three can invalidate the cache silently, so on its own the only symptom is `usage.cache_read_input_tokens` falling to zero. Cache diagnostics, enabled through the `diagnostics` object on your requests, compares consecutive requests and reports whether the model, system prompt, tools or message history diverged.